**Changing the active Endor Labs namespace from Claude Code**

When a different Endor Labs namespace needs to become the active one, a Claude Code user can ask for the change in a prompt such as "switch to namespace my-company.my-project". The value `my-company.my-project` stands in as an example for the user's actual namespace. This prompt is one of those suggested for use after installing the Endor Labs Agent Kit plugin, which sets up endorctl, the Endor Labs CLI.